The demand-draft skill, from the claude-for-legal litigation-legal plugin, produces a sendable demand letter from a completed intake, but it locates most of its value in a refusal. It will not draft until privilege, waiver, admission and settlement-communication posture have been consciously addressed. The failure mode it names is "a letter that waives privilege or constitutes an admission because no one paused to check."